A dental-supply wholesaler's back office has one developer who writes Python and one operations lead who prefers the terminal. Both want to manage the company's Anthropic organization, and the developer assumed it would take hand-built requests because her installed SDK dates from the spring of 2026 and shows nothing for it.

Upgrading solves it. The Admin API, which manages the organization's members, invites, workspaces and API keys, is available in every Anthropic SDK in releases from August 26, 2026 on. The Python SDK exposes it under the beta accessor `client.beta.organization`. The operations lead gets the same API in the `ant` CLI under `ant beta:organization`.

One gap remains after the upgrade. The legacy reports `GET /v1/organizations/usage_report/messages` and `GET /v1/organizations/cost_report` are not in the SDKs and still need raw HTTP.